**Hey all, I want a Claude Managed Agents session to begin working toward a defined outcome the instant it exists. Can the outcome go in the create request?**

It can, through `initial_events` on CreateSession in the Managed Agents beta. This optional array delivers its events and starts the agent loop within the create call. It holds at most 50 events and accepts two types only, `user.message` and `user.define_outcome`:

```json
{
  "agent": "agent_abc123",
  "environment_id": "env_abc123",
  "initial_events": [
    {
      "type": "user.define_outcome",
      "description": "Build a DCF model for Costco in .xlsx",
      "rubric": { "type": "file", "file_id": "file_01..." },
      "max_iterations": 5
    }
  ]
}
```

Validation is all-or-nothing, so every event in the array must be valid for any of them to be accepted.